**Backlog ticket: adopt Claude API version `2026-10-21` in the support-summary service**

**Background.** The service is a C# application that summarizes support conversations through the Claude API. It uses the Anthropic C# SDK, and the major version it currently references is older than 13.

**Why this is a dependency ticket.** An API version is the version of the Claude API that a request uses. Our current package doesn't use `2026-10-21`: SDK majors released before 13 work with the API version that was current at their own release. Support for our goal starts at SDK 13.0.0, which is the first version to use `2026-10-21`. The migration therefore includes crossing a major-version boundary of the SDK.

**Where things live.**
- Package: `Anthropic` on NuGet, at https://www.nuget.org/packages/Anthropic. It installs with `dotnet add package Anthropic`.
- Code: the GitHub repository `anthropics/anthropic-sdk-csharp`. The repository name and the package name differ, so the project's package reference uses the short name `Anthropic`.

**Tasks.**
1. Read Anthropic's guide "Migrating to API version 2026-10-21", which explains how to upgrade.
2. Raise the `Anthropic` package reference to 13.0.0.
3. Rebuild the service and run its test suite against the upgraded package.
4. Deploy once the tests pass.

**Acceptance criteria.** The deployed build references `Anthropic` 13.0.0, which means that its Claude API requests use API version `2026-10-21`.

**Not a solution.** Taking a newer minor release of our current major doesn't close this ticket, because that release still precedes 13.0.0.